**Q: I'm brand new to this plugin and a bit nervous about starting wrong. What do I need to tell Claude before it can prep my client review?**

Two things are required by the `pre-meeting` skill in Anthropic's Claude for Financial Advisors plugin: a household name and/or email address, and the timeframe the review covers, which is quarterly, annual or ad hoc. If either one is missing, the skill tells Claude to ask for both before doing anything else. When you don't care which timeframe applies, it defaults to quarterly. The meeting date and time, and anything specific you want to cover, are optional inputs, and Claude is told to ask about them only if they are ambiguous.